**Why would a multi-comment moderation request to Claude need a bigger output limit, and where do I find the ceiling?**

The reply can be longer. When one prompt holds a batch of messages, Claude returns an entry for each violating message, so you might need to increase `max_tokens`, the parameter that limits output tokens. Anthropic's Python batch moderation example uses 2048, where its single-message example uses 200. In this call, `client` is the Python SDK client and `assessment_prompt` is the prompt containing the batch:

```python
response = client.messages.create(
    model="claude-haiku-4-5-20251001",
    max_tokens=2048,
    messages=[{"role": "user", "content": assessment_prompt}],
)
```

For the maximum number of tokens your chosen model can output, check the "All models" table in the Claude documentation.